Five questions turn an owner's deal and customer records into draft lead criteria. What services do won deals really involve? What size and type of customer are they? What geography, and how far out does the business realistically travel? Which deal sizes are worth the owner's time? What patterns appear among lost or refunded deals? Claude is told to answer these from HubSpot and QuickBooks data when no criteria exist yet, under the speed-to-lead skill of Anthropic's Small Business plugin.